**When hooks saved in the admin console began to apply**

An organization that had already saved hooks in Anthropic's Enterprise Admin Console had them covered by the Claude Code 2.1.336 release. According to the Claude Code changelog, that version added hooks, previously saved ones among them, to the settings the coding tool applies from a console-managed organization. A status line joined the list of applied settings in the same changelog entry for 2.1.336.